**Who turns deliveries to a Claude API telemetry destination on or off**

Whether a registered OpenTelemetry destination receives deliveries from the Claude API depends on whether it is enabled or disabled. Callers are able to choose either setting. They are not the only party that can change it, however, since the API itself disables an enabled destination in some cases. A destination may therefore be found disabled although no caller disabled it. The type that carries this setting is `TelemetryDestinationState`.